Claude for PowerPoint can be deployed with a custom manifest XML file when the Office Store is disabled. After downloading the file from https://pivot.claude.ai/manifest-powerpoint.xml, an IT administrator does the following:

1. Sign in at https://admin.microsoft.com and open Settings, Integrated apps.
2. Select "Upload custom apps", choose "Office Add-in", then "I have a manifest file on this device", and upload the manifest.
3. Assign the entire organization, specific users, specific groups, or just yourself for admin testing.
4. Review the settings and select "Deploy".